`Resource: "*"` is the setting that account-scoped IAM actions need on Claude Platform on AWS, where IAM actions carry the `aws-external-anthropic` prefix. Account scope covers, among others, these four groups: the user profile actions (scoped the same way as `ListWorkspaces`), the external encryption key actions that manage customer-managed key registrations, `ListComplianceActivities` for the Compliance API's audit feed, and the Safety Cases actions for reviewing flagged messages. For all four, a workspace ARN is the wrong resource to name in the statement.